A team runs a Claude Managed Agents deployment on a schedule and wants a notification for each run without polling. The runs that the schedule launches announce themselves through webhooks: one event at the start and one that says whether a session was created. Runs started by hand stay silent on this channel, so a monitor built on these events counts scheduled runs only. The types to subscribe to are `deployment_run.started` for the beginning, `deployment_run.succeeded` for a created session, and `deployment_run.failed` for a run that ended up with no session.